A laboratory equipment distributor has two inboxes to automate with the Claude API. The first gets order questions that fall into a handful of categories. The second gets messages from chemists about instrument faults, to be sorted among a very long list of specialist teams. The developer planned to pick one model for both.

Choosing a model for ticket routing means trading off cost, accuracy, and response time, and the two inboxes may come out differently. Claude Haiku 5.5 (`claude-haiku-5-5`) suits ticket routing as the fastest and most cost-effective current model, so it fits the order inbox. The larger Sonnet model is an option when classification requires deep subject matter expertise, covers a large volume of intent categories (the labels that a ticket can receive), or involves complex reasoning. The chemists' inbox meets at least the first two conditions, so Sonnet is worth considering there.